**`tunnel_id` path parameter**

`tunnel_id` is the only path parameter of the Claude API's Get Tunnel endpoint, `GET /v1/tunnels/{tunnel_id}`. It is a string holding the ID of the MCP tunnel to fetch, in the form `tnl_...`. Get Tunnel is part of the research-preview Tunnels API, which requires the `anthropic-beta: mcp-tunnels-2026-06-22` header and may change without a deprecation period.

```
GET /v1/tunnels/{tunnel_id}
```